Lena, a freelance writer on the Pro plan, asks Claude to tidy the tags on her blog posts and waits for an outline to sign off on. Claude instead asks which tags to keep, gets going, and then requests her go-ahead for the first step.

Her Claude in Chrome side panel runs as a Claude Cowork session, and she has selected "Manually approve." In the Cowork side panel, Claude doesn't create a plan to approve before starting; the classic side panel does that. Here Claude may ask a question or two to clarify what she wants, begins work, and asks for approval before each action.

For every request Lena chooses Allow all for this website, Allow this time only, or Deny. Claude still checks with her before sensitive actions like downloading a file.